**Custom `fetch` support in the TypeScript client**

A custom `fetch` function could be passed to the Anthropic TypeScript SDK (anthropic-sdk-typescript) client starting with version 0.5.4, released on 2023-07-11. The feature let a developer supply a `fetch` function of their own for the client. In the same release, the SDK's API examples were changed to reference the claude-2 model.